**Per-person usage in the Claude Console?**

*I want to know which teammate is spending the most on the Claude API. Where's the per-user filter in the reports?*

There isn't one. Claude Console cost and usage reporting currently can't break down usage or cost by individual users. The available cuts are different: the Usage page (platform.claude.com/usage) filters by Workspace, model, month or day, and API key, while the Cost page (platform.claude.com/cost) filters by Workspace, model, and month. You can learn how many tokens a given API key consumed or what a Workspace spent, but neither page attributes those figures to an individual user.